**Q: Can a hook stop Claude Code from compacting the conversation?**

Yes, a PreCompact hook can, which is the hook type that runs before compaction. Claude Code 2.1.105 (April 13, 2026) added PreCompact hook support for blocking compaction, with two ways to signal the block.

The hook can exit with code 2:

```bash
exit 2
```

Or it can return this JSON:

```json
{"decision":"block"}
```

Either signal is enough by itself, so pick whichever suits your hook script: the exit code if it decides with simple shell logic, or the JSON decision if it already produces JSON.